**Holding back `allowedWorkspaceFolders` until users finish migrating**

`allowedWorkspaceFolders` should stay out of Claude Desktop's policy or profile for now if users' work is in folders the administrator won't list, or if the administrator can't tell. While the key is absent, it limits no folders in Claude Enterprise and doesn't turn on the command sandbox in Code sessions. It can be added to a computer after that computer's users have finished migrating from the cloud provider. From that point, sessions running on the computer open without folders outside the list, so users should first move such work into a listed folder and attach it.